# Design note: an artifact history built from the Compliance API feed

**Goal.** Show a per-artifact history from GET `/v1/compliance/activities`, with a readable title and a marker for outside editors.

**Publishes are not a save counter.** For an artifact created outside a chat, `claude_artifact_published` is recorded on save, private artifacts included, and for some artifacts on edits to stored content that create no new version. Those edits and the automatic saves of a continuing editing session may be recorded periodically per person. The history therefore says "saved" and shows no save totals.

**Outside editors.** A row is marked when `actor_outside_organization` is true, which means the publisher's organization differs from the owner organization, as with someone invited by email who accepted editor access. Older events omit the field, and the history reads that as false.

**Titles are resolved at ingest.** Both title lookups stop working once an artifact is deleted, so the importer runs them early and stores the result.

- If `claude_published_artifact_id` begins with `cart_`, the artifact is a Code Artifact. The importer finds it in List Code Artifacts and reads `name` from the `versions` entry whose `id` equals `claude_artifact_version_id`. This needs the version to be retained, and a `name` equal to the version id is discarded because the title is no longer kept.
- Otherwise it calls Get artifact metadata with `claude_artifact_version_id`, skipping publishes that aren't linked to a version and so lack that id.

**Removal.** A `claude_published_artifact_deleted` activity names the deleted or unpublished artifact in `claude_published_artifact_id`. Retried deletions can yield several such activities for one artifact, so the importer tolerates repeats.